**Is there a self-serve switch for CMEK somewhere in the Console?**

*I assumed customer-managed encryption keys were something I could toggle on myself. In the Claude Console I've set the Data retention page's dropdown to Organization, and no Encryption keys section shows up. Where's the toggle hiding?*

Turning on customer-managed encryption keys (CMEK) is done by your Anthropic account team, so contact them if the feature isn't on for your organization yet.

That is one of two possible causes. When **Organization** is selected on the Data retention page and the **Encryption keys** section is still missing, either CMEK isn't turned on for the organization, or your role doesn't include that section. The second case means CMEK can already be on while your own view shows nothing.